Kenji maintains developer tooling at a media company, including the scripts hooked to the start of each Claude Code session. Last month an edit broke one of them, and nobody told him for a day. He wants to hear when those scripts begin failing across the fleet.

The company uses a Claude Code self-hosted environment (public beta on Team and Enterprise plans), where runners execute cloud sessions on its own hosts. The sample Prometheus alert `ClaudeRunnerSessionStartHookErrors` detects failing SessionStart hooks on those runners. It adds up hook errors per namespace over a 10-minute window and raises a warning when the total stays above 3 for 5 minutes.

```yaml
- alert: ClaudeRunnerSessionStartHookErrors
  expr: sum by (namespace) (increase(claude_code_self_hosted_runner_session_start_hook_errors_total[10m])) > 3
  for: 5m
  labels: {severity: warning}
  annotations:
    summary: "SessionStart hooks are failing"
```

The limit of 3 is a starting point that Kenji should adjust to his fleet size.